Suppose a Claude Messages API request fails while one background tool call has just finished and another is halfway done. The finished call's final result hasn't reached Claude, and the other call's work is still going. Both need handling in the local `messages` list: the unsent result goes in, the unfinished work is stopped, and its call gets a `failed` result. Nothing is sent to the API at this point; the entries matter later, if the history is saved and resent. An error during a wait calls for the same steps. Anthropic's Python async tool loop tutorial puts them in `end_running_calls()`.